**Zite plugin for Claude: comparing tools across databases, tables, fields and records**

The Zite plugin in the Claude marketplace lists 19 tools, covering databases, tables, fields, records, aggregations and bulk record operations. Sorting the tools that create, update and delete by the object they act on shows where coverage is complete and where it has gaps.

| Object | Create | Update | Delete |
|---|---|---|---|
| Database | `create_database` | none listed | none listed |
| Table | `create_table` | `update_table` | `delete_table` |
| Field | `create_field` | `update_field` | `delete_field` |
| Single record | `create_record` | `update_record` | `delete_record` |
| Records in bulk | `bulk_create_records` | `bulk_update_records` | none listed |

Tables, fields and single records each have all three operations. Databases have the thinnest coverage for changes: the plugin can create one, but its tool list contains nothing for updating or deleting a database. Bulk work stops short of deletion, since the list has bulk tools for creating and updating records and no bulk delete tool.

Some database and table tools fall outside this grid. At the database level, `list_databases` and `get_database` join `create_database` to make three tools in total. At the table level, `get_table_schema` is the fourth tool alongside the create, update and delete tools. The field group consists only of the three tools shown in its row.

By count, the plugin has three database tools, four table tools, three field tools and five tools for writing records, which makes 15. The remaining four tools read and analyze records.